**Handling rule for `workflow_run.error`**

`workflow_run.error` should be logged and never read as the end of a run. In Claude Managed Agents (beta) it covers an error of a workflow run (an execution of an agent-written program) or a start the server refused, and its `error` has a `type` plus a `message` that is safe to log. A `null` `workflow_run_id` means nothing started; otherwise track the run until `workflow_run.status_ended`. Runs ending in `error` receive this event first, with the same error.